`input_tokens` appears twice in a Claude Messages API stream that uses web search: in the `message_start` event that opens the stream and in the `message_delta` event near its end. The two values can differ widely, with the later one much higher. An example request to `claude-opus-5-6` reported 2,679 input tokens in `message_start` and 10,682 in `message_delta`.